Consider an agent in Claude Managed Agents that saves a script, corrects a variable name in it and then runs it. Each step matches a built-in tool of `agent_toolset_20260401`. Saving the file to the local filesystem is the job of `write`. Swapping the old name for the new one is a string replacement, which `edit` performs. Running the script means executing a bash command in a shell session, and that tool is `bash`.